**An uncapped session is already running: can it be limited now?**

It cannot. Claude Managed Agents (beta) answers with a 400 error when you try to put a spend cap on an existing session that was created without one. Sessions that started with a cap are more flexible: you may remove it whenever you like, or move it to any value strictly above the list-priced total consumed so far, and work paused by the cap picks up again. The cap is the `budget` field, which has to be present in the creation request.